**Someone told me Coinbase runs Claude agents for customer support at real volume. Is that right?**

Yes, according to Anthropic's guide "Building Effective AI Agents." Coinbase is a cryptocurrency exchange that the guide described as managing $226 billion in quarterly trading volume, and it built agentic customer support systems powered by Claude. Anthropic reported that those agents handled thousands of messages per hour while maintaining 99.99% availability. The guide called that level of availability critical, because Coinbase's customers need constant access to their funds. Coinbase appears there as one example of organizations seeing significant results from autonomous agents in production.